A team lead at a small game studio spends Monday mornings clicking through dozens of tickets to work out what changed, who owns what, and which internal guides are out of date. Her team tracks everything in YouTrack, and she wants Claude to work with that tracker directly.

The YouTrack plugin, listed in the Claude marketplace with the tagline "Plan and track work in YouTrack," is built for this. It connects Claude to YouTrack so Claude can find and summarize issues, create and update work, and manage assignees, links, tags and comments. Claude can also log time and search or update knowledge base articles.

She adds it with the "Add to Claude" button on the marketplace listing. One condition applies: the plugin requires automatic OAuth client registration in YouTrack.